Sending a tool argument in the body without its mirrored header gets an MCP request rejected. Suppose a call over Streamable HTTP includes `"region": "us-west1"`, the tool's schema marks that parameter with `x-mcp-header`, and the client sends no matching header. The server has to answer 400 with error code `-32020`, called `HeaderMismatch`, and a gateway on the path is free to answer 400 too. The header that should have been present is `Mcp-Param-Region`. SEP-2243, created on 2026-02-04, defines this case using the earlier code `-32001`.